**Reply to the customer or run a function?**

Every first response to a customer message puts Anthropic's example support chatbot, written with the Anthropic Python SDK, at a fork: show text, or execute a tool. It decides by looking at the last item in the Claude API response's content list.

```python
response.content[-1].type == "tool_use"
```

When the comparison is true, that last item tells the application which tool to run (`name`), which arguments to pass (`input`) and which identifier marks the call (`id`). This item is the `tool_use` block.